**The `workspace_role` body parameter**

`workspace_role` is the body parameter of the Claude API's Update Service Account Workspace Member endpoint (`POST /v1/organizations/workspaces/{workspace_id}/service_accounts/{service_account_id}`). Its type is `NoBillingWorkspaceRole`, and it names the new role for the service account in the workspace given in the path. The value sent replaces the role that the service account currently has in that workspace. A request body looks like this:

```json
{
  "workspace_role": "workspace_admin"
}
```